Memorised training data is a risk whenever a structure predictor is tested on complexes already deposited in the public database it learned from. That condition held for every known binder scored against PD-L1, since each has a public co-crystal structure with the target, and some may have been partly recalled. Any such recall failed to lift atezolizumab, durvalumab or KN035, yet it may have flattered the binders the screen did recognise. The warning is among the caveats of the Binder Gauntlet back-tests, published in Anthropic's life-sciences repository.